**`forceLoginOrgUUID` when keeping sessions (Claude Desktop on 3P)**

`forceLoginOrgUUID` takes the organization's ID and belongs in the Claude Code managed settings that an administrator deploys to keep the sessions of Claude Desktop on third-party (3P) users. The key is required when developers on those devices sign in to the Enterprise Admin Console from Claude Code. Without it, Claude Code ignores the console settings on those devices. It is deployed together with `cleanupPeriodDays` set to `36500` and, where the managed settings are new, `parentSettingsBehavior` set to `"merge"`.